`scope.workspace_id` holds the real ID of an API key's workspace, including when that workspace is the Default Workspace, on API version `2026-10-21` of Anthropic's Admin API. It is part of `scope`, which stands in for the old `workspace_id` response field on API key list, retrieve and update. The old field disappears with no error, while the list endpoint's `workspace_id` filter keeps working unchanged. A key that covers all workspaces has no `workspace_id` in its scope and looks like this:

```json
{"scope": {"type": "organization"}}
```